Kwame's seat-selection panel for a theatre booking tool already renders in the chat. His next question is how the panel talks to the chat application around it and to his own server.

The `build-mcp-app` skill in the `mcp-server-dev` plugin (anthropics/claude-plugins-official) answers this in `references/apps-sdk-messages.md`. The file documents the `App` class API: messaging between the widget (the interactive component shown in chat), the host (the application that renders it) and the MCP server. It also covers lifecycle and supersession.

The skill's main instructions use parts of this API. To follow the host's theme, a widget reads it after `connect()`:

```ts
app.getHostContext()?.theme
```

It then uses `app.onhostcontextchanged` for live updates. A widget can also call a helper tool on the server through `callServerTool`. For the `App` class API itself, Kwame opens `references/apps-sdk-messages.md`.